**Q: We're about to roll out a remote MCP server so staff can book rooms through Claude. We'll only share the URL internally, so can we skip the login step?**

Don't skip it. A remote MCP (Model Context Protocol) server with no sign-in accepts requests from anyone holding its URL, whether or not they work for you. In your case, any person who gets the address could book rooms. For chat in the Claude app to connect, the server also has to be reachable over the public internet, so it can't be tucked away on a private network. Put a sign-in in place before real users connect.